**One of our memories was renamed a couple of times and then deleted, so I figure its history on Amazon Bedrock is unreachable now. Is there any way to trace it?**

You can still trace it. The beta List Memory Versions endpoint for Managed Agents memory stores on Amazon Bedrock takes a `memory_id` query parameter, which returns only the versions of the memory with that `mem_...` ID. The filter follows renames, so versions written under earlier paths are included, and it keeps working after the memory has been deleted.

```
GET /anthropic/v1/memory_stores/{memory_store_id}/memory_versions?memory_id=mem_011CZkZ9X2dpNyB6YbtxvB6e
```

Each returned version carries a `path` field with the memory's path at the time of that write, unless the version is redacted.